A Claude API conversation begins on Claude Fable 5.1, upgrades mid-way, and carries its earlier reasoning along intact. Later it returns to Claude Fable 5.1, and the reasoning added during the upgraded turns is dropped without an error. The cause of this one-way behavior is that Claude Fable 5.1 is unable to read the thinking blocks produced by Claude Fable 5.2.